**I maintain our attribute schema, and several teammates edit the catalog. Can the Merchkit plugin handle schema work and show me what changed?**

It covers both, according to Merchkit's listing in the Claude marketplace. For taxonomy and schema management, the Merchkit plugin lets you inspect and edit four things through Claude: attribute definitions, acceptable values, AI generation instructions and attribute classes. For oversight, it lets you track and audit changes to your product catalog across team members. So the person responsible for the schema can adjust the definitions and review the edits made to the catalog by colleagues from the same conversation with Claude.